Prepaid credits cover two activities in one Claude marketplace plugin: phone calls to US businesses and place suggestions, which are its suggestions of businesses to call. The credits are drawn from an account that is created automatically, with free credits included, when the user connects by signing in with Google or email. The plugin and the account are both named PlaceCall.